`response.content` in the Claude API Python SDK holds the blocks of Claude's reply, and filtering it for `type` equal to `"tool_use"` yields the tool calls. A count above one means that Claude called tools in parallel. Every such block exposes `name` and `input`, which route the call to the right tool, and `id`, which labels the result sent back.

```python
tool_uses = [block for block in response.content if block.type == "tool_use"]

if len(tool_uses) > 1:
    for tool in tool_uses:
        print(f"  - {tool.name}: {tool.input}")
```